# The reach of a key: parent organizations and single organizations on Claude Platform

A parent organization contains other organizations, so an administrative key raises a question of reach: does it cover one organization or all of them? Releases on December 8 and 9, 2026 changed the answer for several keys.

Centralized Management left beta on December 8. It made admin.claude.com the place to create an Admin API key that works across all of a parent's organizations. Two conditions apply: the parent organization must be enrolled, and it must include a Claude Enterprise organization. In the same release, Admin API keys newly created in claude.ai or the Claude Console were set to cover one organization. Keys that already existed kept their access.

Compliance API keys restricted to one organization gained visibility that day. In the Activity Feed, the Compliance API's record of activities, such keys began to return sign-ins, sign-outs, and changes to the parent organization's security settings. The change reached parent organizations gradually, so it did not appear everywhere on the release date. Keys for the parent organization returned the same activities as before.

Scope matters as well as reach. On December 9, a Compliance Access Key with the `read:compliance_org_data` scope became able to read an organization's connectors and connector requests. It does so through the Admin API's Connectors API, which was in beta for Claude Enterprise organizations. The approvals, denials, and blocks that Enterprise Admin API keys make are recorded in the Activity Feed.